Two developers share the work on a genealogy site. One has an open request for Anthropic to review the site's connector, so that hobbyists can register while adding it in Claude. The other wants to edit the OAuth app that the live server uses and assumes the two jobs are independent.

They are linked. The first developer is setting up sign-up from your connector, the Claude Platform beta feature that offers **Continue with Claude** in a dialog box to people who add a connector. If a change to the OAuth app starts a review of the app, the open connector review request is canceled. Its connectors return to **Test link only** or **Not approved**.

Should the second developer's edit start a review, the pair will need to request the connector review again after the app's review ends. Behavior can change during the beta.